**Decision guide: does your research need fit Anthropic's AI for Science Program?**

The AI for Science Program awards free API credits to academic and nonprofit researchers. Match your need to one of the cases below before you apply.

**You want to call Claude models through the API today.** No application is required. Creating a Claude Console account gives immediate API access to the Claude model family, and you do not have to contact Anthropic first.

**You want help paying for API use of the standard Claude models.** The program fits this need. Its credits cover Anthropic's standard model suite through the API.

**You want to chat with Claude in the browser.** The program does not help here, because its credits do not apply to the Claude web app.

**You want an experimental, non-standard or unreleased model.** The program cannot provide one. Anthropic keeps this free, high-volume program sustainable by not extending nonpublic or experimental models through it. Access of that kind is reserved for a very limited number of pre-deployment testing partnerships, which sit outside the program. Anthropic continually evaluates its offerings and may consider adding models in the future, but a proposal should rest on the standard suite.

**You want to finetune Claude, that is, train it further on your own data.** Anthropic does not currently provide finetuning access via an API. Finetuning of Claude models is in preview mode via AWS Bedrock, and the AI for Science Program does not cover it.